**Frozen reference in a pairwise eval**

The frozen reference is the set of baseline outputs that a pairwise eval of a Claude app compares against during hillclimbing, meaning repeated rounds of trying variants to improve the score. The baseline's outputs are saved to disk once, for example at `baseline/ref/<id>.html`. Every later variant's fresh output is judged against those saved artifacts. The reference is never regenerated, because doing so silently changes what "win rate" means between rounds.